**Worked example: replacing `Runner.run` with guardrails intact**

An expense agent on the OpenAI Agents SDK ran with `result = await Runner.run(agent, msg)` and read its text from `result.final_output`. The Claude Agent SDK replacement in Python is `ClaudeSDKClient`, an async context manager: `.query(msg)` sends the message, and iterating `.receive_response()` delivers each tool call, text block and the final result in order as they arrive.

The guardrails become plain functions that return `(allowed, message)`.

```python
import re
from claude_agent_sdk import ClaudeSDKClient

def has_dollar_amount_check(user_input: str) -> tuple[bool, str | None]:
    if re.search(r"\$\d+", user_input):
        return True, None
    return False, "I need a dollar amount to process this. Please include one (e.g., '$47')."

def has_decision_check(result: str) -> tuple[bool, str | None]:
    if re.search(r"\b(approv|flag|review)", result, re.IGNORECASE):
        return True, None
    return False, "I couldn't reach a clear approve/flag decision. Please resubmit."

async def run_claude(msg: str) -> None:
    allowed, rejection = has_dollar_amount_check(msg)
    if not allowed:
        print(rejection)
        return
    messages = []
    async with ClaudeSDKClient(options=expense_options) as client:
        await client.query(msg)
        async for event in client.receive_response():
            messages.append(event)
    final = messages[-1].result
    ok, override = has_decision_check(final or "")
    print(final if ok else override)
```

Here `expense_options` is the agent's `ClaudeAgentOptions`. The input check runs before the client starts, and a message such as "Lunch with Acme" returns early without raising any tripwire exception. "Lunch with Acme, $47" passes and reaches the loop.

Indexing `messages[-1]` works because `ResultMessage` is always the last event, after any `SystemMessage`, `AssistantMessage` and `UserMessage` events. Besides `.result`, it carries `.usage` and `.total_cost_usd`. The output check runs on that result after the loop ends and overrides it on failure. Its stem match is deliberately permissive and should be tightened for production.